A Rust firmware-flashing assistant already reports tool problems through the SDK helper `error_result()`. Its developer is now letting slow flash jobs finish in the background, and plans to reuse that helper and chain a progress marker onto it.

That marker is the `status` field of async tools on the Claude Messages API, where a slow call is answered first as running and again later with its outcome. In the Rust SDK, `error_result()` is the wrong starting point for such a block. It sets `is_error`, and a `tool_result` block can't have both `status` and `is_error`.

Any result that carries a `status` starts from `call.result("...")` and adds `.status(...)`. For the first answer to a flash job:

```rust
call.result("Flashing started.").status(ToolResultBlockParamStatus::Running)
```

Built this way, the block has `status` and no `is_error`.